Inlined reference material and full-size media are the two kinds of bulky input that a Claude API cost estimate hunts for in request code. Inlined reference material means documentation or a manual placed into every request. Full-size media means images, PDFs or large files that enter the context at full size. Reading the code shows whether either pattern is present, which is a structural fact about how the application builds its requests.